Managing PineAI agents, chat sessions and scheduled business reports from Claude relies on a set of named tools. Agent names appear in `createAutonomousAgent`, `enableAgent` and `getAgents`. Chat sessions have `createChatSession` and `getSessionMessages`. Schedules and runs are covered by `createSchedule`, `deleteSchedule`, `getScheduleCount`, `getScheduleRuns` and `getRunHistory`. These ten tools belong to Pine Labs One, the connector that links Claude to a merchant's Pine Labs account.